A QA tester opens an old chat, finds a blank transcript behind an error banner, and wonders whether to file a bug. The assistant-ui × Claude Managed Agents quickstart (anthropics/claude-quickstarts) lists this as one of two minor edges left deliberately after review, because fixing them costs more complexity than they're worth.

The first happens when a chat's very first history fetch fails while the live event stream stays healthy. The transcript can stay empty until the next send, or a hiccup in the stream, retries the load. Sending always re-awaits the load first, so it self-heals.

The second involves two custom-tool calls parked at once whose result POSTs both fail. They share one backoff timer and can retry out of step. Every success or failure re-sweeps the pending set, so they converge. A hard stall needs one to silently exhaust all its attempts first.